Yusuf's company sends all of its Claude Code traffic to Google Cloud's Agent Platform through a shared LLM gateway. When he gets `Google Cloud credentials expired or invalid`, he follows a teammate's habit and runs `gcloud auth application-default login`. The sign-in succeeds, yet the 401 returns.

His environment has `CLAUDE_CODE_SKIP_VERTEX_AUTH` set, and that setup has its own fix. When Claude Code routes through an LLM gateway with this variable set, the credential to refresh is the gateway token. Yusuf updates the token in `ANTHROPIC_AUTH_TOKEN` or `ANTHROPIC_CUSTOM_HEADERS`, whichever holds it, and then retries.

The `gcloud` login he tried is the step for people who authenticate with application default credentials. If the hint in his message had said credentials are managed by this environment, the app that launched Claude Code would own the credential, and he would retry or contact his administrator.